**Q: We're going with Vertex and Google OAuth for the Claude Office add-in. I think that means `entra_sso` can stay off?**

Yes, leave it off. Setups that don't need Entra, such as Vertex with Google OAuth or a static gateway config, should omit it, and users then see no Microsoft prompt.

In the claude-for-msft-365-install manifest, `entra_sso=1` makes the add-in acquire an Entra ID token at startup. It's for deployments that need the user's Microsoft identity: Bedrock uses the token as the STS web identity, a bootstrap endpoint uses it as Bearer auth, and per-user attributes travel inside it as `extn.*` claims. Anyone turning it on should obtain admin consent first; otherwise every user gets a Microsoft consent dialog on first open.